**Which preprint server holds basic research and which holds clinical research**

Clinical and health research preprints (manuscripts shared before peer review) belong to medRxiv, the server that specializes in those fields. Basic life science work, spread over more than 25 disciplines and over 310,000 preprints, is found on bioRxiv. One organization, openRxiv, runs the two servers. A Claude user who needs either collection uses the same integration, the bioRxiv connector.